Lucía leads a platform team and is writing onboarding notes on Claude Code. A new hire asks which model handled permission decisions in auto mode as of version 2.1.210, and whether that model could switch partway through a long session.

The component in question is auto mode's permission classifier. Claude Code 2.1.210 made this classifier default to Sonnet 5 for external sessions. The changelog lists it as an improvement to auto mode and gives two conditions: the choice is validated on the session's first request, and it is then pinned for the session.

Lucía's note therefore has three parts. In 2.1.210, the default classifier for external sessions became Sonnet 5. The validation happens when the session makes its first request. Pinning then keeps that choice fixed for the rest of the session.